Not everything a developer does with Git is open to an agent on a self-hosted Claude Managed Agents server. Agents can read cloned code and push to allowed branches, but pushing a tag and deleting a branch are unavailable, and so are SSH and Git LFS. When choosing repositories for agent sessions, check each one against the Git settings and limits of self-hosted Claude Managed Agents.